**`Cannot read properties of undefined (reading 'messages')` on my Claude caching call, TypeScript SDK. Cause?**

Look for `beta.promptCaching` in the failing line. This call is outdated:

```typescript
client.beta.promptCaching.messages.create(/* ... */);
```

It can throw `TypeError: Cannot read properties of undefined (reading 'messages')`, typically once the SDK has been upgraded or when the code was taken from an outdated example. Prompt caching, which reuses a prompt prefix across requests to lower cost and latency, is available on `client.messages` with no beta prefix. Change the line to:

```typescript
client.messages.create(/* ... */);
```

Calling the right method doesn't turn caching on by itself. The Messages API requires `cache_control` in the request, at the top level or on content blocks.